Diego notices that his Model Context Protocol (MCP) proposal file says one stage while the label on its pull request says another. He has push access to his branch and is tempted to fix the mismatch himself.

The Specification Enhancement Proposal (SEP) process settles both questions. The `Status` field in the SEP file is canonical, and the matching PR label exists only for filtering, so the file is the one to trust. Diego should not edit `Status` or the labels on his own initiative; as the author he asks his sponsor, the person acting on the sponsoring group's behalf. If the sponsor lacks write access to the branch, the sponsor sets the field through the author, so Diego would then commit the value that the sponsor directs.